**Q: I added a custom header with the value 0042 for model calls, and now my self-hosted Claude Managed Agents server won't start. What happened?**

The value probably isn't quoted. `inference.headers` is a map of header name to value that the server adds to every model call, and the server refuses to start when an unquoted value is one that YAML doesn't read as text. Both `0042` and `true` fall into that group. Put quotes around every fixed value. With an example header name:

```yaml
inference:
  headers:
    x-team-code: "0042"
```

This setting has no default and no environment variable. It is file only, so it belongs in the server's YAML settings file: `compose.config.yaml` on Docker Compose, or the Helm chart's `server.config` value on Kubernetes.